Conversation history in the Claude iOS app keeps a record of the tools that Claude uses to act in the device's apps. When Claude uses a tool to take an action in an app such as Calendar, Reminders or Maps, for instance creating an event or adding a reminder, that use is preserved in the history in the same way as any other tool use.